**When I'm working in the Claude desktop app and a task involves a website, do I have to jump over to Chrome and do that part myself?**

Not if you connect Claude in Chrome, the browser extension for paid plans, to Claude Desktop. You can control browser actions from Chat, Claude Cowork, and Claude Code in the desktop app. When a chat, task, or session touches a website, Claude can open the browser directly in Chrome and do the work there, clicking, typing, and filling out forms the way a person would. You stay in your window while Claude handles the browser.

In chats, the connector is disabled by default and has to be enabled for each conversation. Letting Claude act on websites on your behalf is still risky despite Anthropic's safety classifiers.